# Worked example: from failing spans to a Datadog incident

Suppose a service named `web` is returning server errors on `GET /users`. This walkthrough uses Datadog endpoints from the datadog-api skill's reference in Anthropic's claude-tag-plugins repository.

First, the engineer searches spans, the records that make up an APM (application performance monitoring) trace. Span query syntax mirrors log query syntax:

```
service:web resource_name:"GET /users" @http.status_code:>=500
```

That string goes into `filter.query` of `POST /api/v2/spans/events/search`, whose body is wrapped in a JSON:API envelope, meaning that the fields sit under `data` and `attributes`:

```
{"data":{"type":"search_request","attributes":{"filter":{"query","from","to"},"sort","page":{"limit","cursor"}}}}
```

To reconstruct one trace, the engineer searches again with `trace_id:<id>` and sorts by `timestamp`. Aggregating the spans uses `POST /api/v2/spans/analytics/aggregate`, which takes the same envelope, with `attributes.compute` and `attributes.group_by` working like log aggregation.

Ownership comes next. `GET /api/v2/services/definitions` returns Service Catalog definitions, covering owner, team, links and contacts, and takes a `schema_version` param.

Before opening an incident, the engineer looks for existing ones with `GET /api/v2/incidents/search`, whose `query` takes strings such as `state:active severity:SEV-1`. The reference warns that the incident endpoints are unstable/beta and their shapes may shift. A new incident is created with `POST /api/v2/incidents`:

```
{"data":{"type":"incidents","attributes":{"title","customer_impacted":false,"fields":{"severity":{"type":"dropdown","value":"SEV-3"}}}}}
```

As work continues, `PATCH /api/v2/incidents/{id}` updates fields and state transitions, and `GET /api/v2/incidents/{id}/relationships/todos` returns the todo items. Attachments such as postmortem links are handled through `GET/PATCH /api/v2/incidents/{id}/attachments`.